Sales at a landscaping-estimate software company has signed a customer that doesn't meet the bar for the safeguards program that its other customers use on Claude Platform. The customer goes live next week, and the developer wonders where its requests should run.

A customer that isn't eligible for Enterprise Frontier Safeguards (EFS) gets served from a separate workspace, and the company creates that workspace before serving the customer. EFS is off there, and Human Review, an Anthropic team's review of what safety monitoring finds, is on. Storage deserves a check too. If the product calls a model that requires 30-day data retention, that workspace needs the **Anthropic managed** card in the Claude Console, which is the option for storage that Anthropic runs. The extra workspace is optional for a company whose customers all qualify for EFS.